Suppose Claude directly called a server tool, which the Claude API runs, in the same turn as one of your client tools, and the response held no result for the server call. The missing result arrives first in the next response, once your client `tool_result` blocks are submitted. New content from Claude follows, and the response has its own `stop_reason`, for example `end_turn`. To match that leading block to its call, compare its `tool_use_id` with the earlier `srvtoolu_` id. For a deferred web fetch, the block's type is `web_fetch_tool_result`.